**Q: Built with Opus hackathon: top finishers were mostly pro developers, right?**

No, it was the other way around. The description of Jun Tsuji's Code with Claude session on the democratization of software development says that four of the top five winners of the global Built with Opus hackathon weren't professional developers. The figure refers to those top five winners, and the description offers no count for the wider field of entrants. Tsuji's session drew on the hackathon in discussing a shift that the description states directly: the barrier to building software has fallen, and the real constraint has moved from "can you code?" to "can you put the problem into words?"